After working three small cases by hand and getting the same answer each time, a teenager training for a national contest is ready to write the pattern down as a general claim. Are three cases enough?

Not necessarily, says Pattern 17, "Test past the first nontrivial block", one of the verifier patterns in Anthropic's math-olympiad plugin in the claude-plugins-official repository. Before accepting a pattern from small cases, identify where the structure first becomes nontrivial. She should ask "what makes the small cases easy?", find the parameter value where that degeneracy disappears, and confirm that the claim survives at least one case beyond it.

The file illustrates this with "Checked m = 1, 2, 3: all blocks have rank 1." For m ≤ 3 the blocks are only 1×2, so rank 1 is forced. The first 2×2 block appears at m = 4, and there the claim fails.